**Q: Can I just hand Anthropic my issuer's signing keys when setting up workload identity federation, rather than hosting a key endpoint?**

Yes, with inline keys. When calling the Claude API's beta Create Federation Issuer endpoint, set `jwks` to an object with `type: "inline"` and `keys`, an array of JWK (JSON Web Key) objects holding at least one key. Anthropic performs no network fetch for the keys. Here `jwk.json` contains one JWK object, and `$OAUTH_TOKEN` is an OAuth access token with the required `org:admin` scope:

```bash
curl https://api.anthropic.com/v1/organizations/federation_issuers \
    -H 'Content-Type: application/json' \
    -H 'anthropic-version: 2026-10-21' \
    -H "Authorization: Bearer $OAUTH_TOKEN" \
    -d '{
          "issuer_url": "https://idp.example.com",
          "name": "internal-idp",
          "jwks": {"type": "inline", "keys": ['"$(cat jwk.json)"']}
        }'
```

The issuer URL is then only matched as the JWT's `iss` claim.